**How pasted text reaches a Claude Code prompt hook**

When pasted content collapses to a `[Pasted text #N]` placeholder in Claude Code, a hook checking the prompt doesn't get the placeholder. It gets the full pasted content at that position. In sessions that mark pasted text for Claude, two extra lines wrap it: `<pasted_content id="…">` before and `</pasted_content id="…">` after. Parsing logic has to allow for those lines. All of this arrives in the `prompt` field that `UserPromptSubmit` hooks receive in addition to the common input fields.